**How to cut off a departing customer in Claude Platform OAuth**

When a business cancels your product, you may know who the customer is without having a token at hand. The revocation endpoint of Claude Platform OAuth (a Beta Service, subject to change) covers this case. It follows token revocation (RFC 7009) and also takes connection IDs and user profile IDs.

**1. Choose one identifier.** Send exactly one of `token`, `connection_id`, and `user_profile_id`; none or several returns `invalid_request`. A user profile is the record in your own Claude organization that stands for the customer. A connection is the record of a link to your app, and its ID starts with `ocon_`. A customer's connection ties their Claude organization to one of your user profiles.

**2. Get a client assertion.** This short-lived JWT is signed by your identity provider and sent by your back end to authenticate your OAuth app. JWT client authentication (RFC 7523) applies here, as at the PAR and token endpoints. A confidential client can send `client_secret` instead.

**3. Send everything in the body.** Credentials in the query string are rejected.

```bash
curl https://auth.claude.com/v1/oauth/revoke \
  -H "Content-Type: application/x-www-form-urlencoded" \
  --data-urlencode "client_id=$CLIENT_ID" \
  --data-urlencode "client_assertion_type=urn:ietf:params:oauth:client-assertion-type:jwt-bearer" \
  --data-urlencode "client_assertion=$CLIENT_ASSERTION" \
  --data-urlencode "user_profile_id=$USER_PROFILE_ID"
```

**4. Handle partial results.** If the profile has too many connections for one request, the endpoint answers `invalid_request` and might have ended only some of them. End the rest with each `connection_id`. After a `503`, retry with backoff, the same parameters, and a new client assertion. A retry by `user_profile_id` belongs within a day, while a retry by `connection_id` works at any time.